One of the tools behind a clinic's scheduling agent books a room, and Andre doesn't want his loop to run that booking twice for a single request from the agent.

The `run_gate_loop` function in the Claude Cookbook's MongoDB Atlas fraud-review example has the guard he needs for Claude Managed Agents. It keeps a `responded` set of event IDs next to `pending`, the dict of `agent.custom_tool_use` events keyed by ID. At each `requires_action` pause it skips IDs that were already answered and IDs missing from `pending`, so each custom-tool call gets exactly one result. In this shortened Python version, `stop` is the idle event's `stop_reason`, `handlers` maps tool names to functions, and `send` posts the result to the session:

```python
responded: set[str] = set()  # created once, before the event loop

for event_id in stop.event_ids or []:
    if event_id in responded:
        continue
    call = pending.get(event_id)
    if call is None:
        continue
    result = handlers[call.name](call.input)
    responded.add(event_id)
    send(event_id, result)
```